**I keep seeing the JFrog plugin in the Claude marketplace, and I'm trying to explain to my team lead what it's for. What's the point of connecting Claude Code to JFrog?**

The plugin's marketplace listing gives two purposes. One is to simplify administration of the JFrog Platform, which covers tasks such as repository creation and permission management. The other is to "bring DevSecOps context directly into agents' development process," so an agent doing development work in Claude Code has that context available as it builds. A short version for your team lead: JFrog describes its official Claude Code plugin as a way to make platform administration simpler and to give agents the context to build secure, compliant software.